**`stop_reason` on batched structured outputs**

`stop_reason`, the field in a Claude message that records why generation stopped, deserves a look before you use a `succeeded` result from the Message Batches API when the request used structured outputs, meaning the response was expected to follow your schema. In rare cases the result might not match that schema despite the `succeeded` type. On models later than Claude 5.5, a stop reason can tell you when this has happened.